The hygiene sweep in the `wrap-up` skill of anthropics/launch-your-agent is a cleanup pass over a Claude Managed Agent build, with four tasks. Claude archives finished sessions. It checks the deployment's `initial_events` for literal dates. It checks that the API key only ever lived in `.env`. Finally, if there is no golden case yet, it saves a passed run at this path:

```
evals/case-01/expected.md
```